**What assertion grading cannot see**

An Agent Skill's output can satisfy every graded check and still miss what the user wanted. Assertions, the verifiable statements written for each test case, cover only the concerns their author foresaw, and analyzing pass/fail patterns across runs shares that limit. Unexpected flaws and qualities that resist a yes-or-no test slip through. The gap is closed by having a person read the real outputs of every test case next to its grades, the stage of the eval workflow known as human review.